**Claude Team, Ultra and Max plans and the API**

Claude Team, Claude Ultra and Claude Max are the three plans that Anthropic named on October 7, 2026 as including API credits. The credits are monthly rather than a one-time grant, and they have to be claimed; Anthropic published instructions for claiming them under the title "API credits for Max, Ultra, and Team plans."